**I transferred to a different office, but Claude for Government still lists me under the old group. Where's the setting to switch myself over?**

Users in Claude for Government cannot move themselves between organizations, so there is no such setting for you. The Organization field on the Account tab shows which organization you belong to within your agency's tenant, and like the rest of that tab it is read-only.

To get it changed, start with your organization's owner, who manages the users, seats, and settings for the organization. The owner can pass your request on to a tenant administrator. This route differs from a name or email correction, which goes to the team running your agency's identity provider or directory.